**Q: My study is low-risk, so I figured Claude could write a condensed adverse events part when running the clinical-trial-protocol skill. Is that how it works?**

That is not what the instructions say. In `references/04-protocol-operations.md`, Anthropic's clinical-trial-protocol skill marks this requirement for protocol Section 8.3, Adverse Events and Serious Adverse Events: "CRITICAL: Generate ALL subsections 8.3.1-8.3.9 with complete regulatory definitions." Claude is therefore told to produce every subsection from 8.3.1 through 8.3.9. They begin with the definition of adverse events (8.3.1), the definition of serious adverse events (8.3.2) and classification (8.3.3). The target length for Section 8.3 is 300 lines.